**Q: I've run conversion tests for years and I distrust raw signup counts. My understanding is that WordPress Lead Generation & CRO - Automations.app measures something stricter than that. Correct?**

Yes. According to its listing in the Claude marketplace, the WordPress Lead Generation & CRO - Automations.app plugin compares results on qualified leads per 1,000 visitors, not just on clicks or signups. The measure counts leads that are qualified rather than every response, and it expresses them as a rate against visitor numbers. Under that comparison, a form that collects more signups does not come out ahead unless it also produces more qualified leads for every 1,000 visitors. The plugin's `wordpress-lead-quality-attribution` skill is the one devoted to measuring qualified leads.